An agency builds chatbots for several retailers and keeps each client in its own Claude Console workspace. The owner asks for spending per client and per model, ideally hour by hour.

The cost endpoint of the legacy Usage and Cost API, `/v1/organizations/cost_report`, meets most of that request. Adding `group_by[]=workspace_id` splits costs by workspace, which here means by client. Adding `group_by[]=description` gives the detailed breakdown, and responses grouped this way include parsed fields such as `model` and `inference_geo` (the inference geography), so the agency can read the model from its own field.

Hourly costs are the part it cannot supply. A time bucket is the fixed interval over which data is aggregated, and the cost endpoint offers only daily buckets (`1d`). For a new integration, Anthropic recommends the Usage and Cost Analytics API, which is in beta.